**Recording what the API returned to Claude Code**

To see the Messages API responses that Claude Code receives in your OpenTelemetry data, set the environment variable `OTEL_LOG_RAW_API_BODIES`. Once it is set, successful responses are logged as events, and without it those events are never sent. Failed requests are reported by a different event, `claude_code.api_error`. In your backend, the successful responses appear under the event name `claude_code.api_response_body`, with `event.name` equal to `"api_response_body"`.